**Four mistaken beliefs about prompting for the advisor tool**

The advisor tool (beta header `advisor-tool-2026-03-01`) lets an executor model ask a higher-intelligence advisor model for guidance mid-generation. Anthropic offers two optional prompts that raise the number of consults: a coding block for Claude Haiku 4.5 and a short checkpoint block for Opus executors, which is described for the Opus family rather than one version.

**"Every Opus agent should carry the checkpoint."** It is not a default. Add it only after you have watched Opus skip the advisor on tasks where a consult would have helped.

**"Extra consults can only improve results."** Anthropic's testing of a close variant of the Opus checkpoint found otherwise. Tasks where Opus had been under-calling gained roughly 7 to 10 percentage points in pass rate, but Opus also over-called on tasks whose first action needs no planning. Across a mixed workload the net effect was roughly flat.

**"The executor has to brief the advisor through arguments."** The Haiku coding block presents the advisor as a stronger reviewer who sees the full conversation transcript. There are no parameters on `advisor()`. The call itself forwards the task along with every tool call and result.

**"Green tests let the executor dismiss the advice."** Under the Haiku coding block, a passing self-test only shows that the test doesn't check what the advice is checking. Grounds for adapting are narrower: a step that was followed and failed empirically, or primary-source evidence against a specific claim. When data already retrieved points one way and the advisor points another, the executor surfaces the conflict in one more reconcile call instead of changing course silently.